**Troubleshooting: Claude Code Remote Control pushes are missing or late**

Remote Control, which connects your phone or browser to a Claude Code session on your machine, can send mobile push notifications while it is active. Work through these causes when they don't arrive.

**`/config` shows "No mobile registered".** The phone needs to refresh its push token. Open the Claude app on the phone. The warning doesn't necessarily vanish right away, since it clears the next time Remote Control connects.

**The phone is an iPhone.** Focus modes and notification summaries on iOS can hold back or suppress a push. Review **Settings > Notifications > Claude**.

**The phone runs Android.** Delivery can lag under aggressive battery optimization. In system settings, exempt the Claude app from battery optimization.

**You were typing in the terminal.** This is intended behavior. Claude Code sends no mobile push while you type in the connected terminal.

**Only permission prompts and questions are silent.** Check whether `CLAUDE_CLIENT_PRESENCE_FILE` is set. Outside server mode (the mode in which one `claude remote-control` process serves multiple sessions), this variable holds the path of a marker file, and Claude Code uses it to skip pushes for permission prompts and questions any time you are at the machine. The file is meant to be managed by a screen-lock listener or similar tool that you configure, which creates it on unlock and deletes it on lock. Lock the screen and verify that your tool really deletes the file.